**Capturing the session ID and final result in a TypeScript Agent SDK run**

TypeScript code driving a Claude Agent SDK agent usually watches for two messages: the opening one that carries the session ID, and the closing one that reports the outcome. The first matches `message.type === "system" && message.subtype === "init"`, and the second matches `message.type === "result"`. Both come from looping with `for await` over the package's `query` function.

```typescript
import { query } from "@anthropic-ai/claude-agent-sdk";

for await (const message of query({
  prompt: "what files are here?",
  options: { allowedTools: ["Glob"] }
})) {
  if (message.type === "system" && message.subtype === "init") {
    console.log(message.session_id);
  }
  if (message.type === "result") {
    console.log(message.subtype);
  }
}
```